Linux computers running Claude Desktop on a cloud provider migrate nothing to Claude Enterprise until an administrator turns the migration on. The administrator copies the **Organization ID** from **Organization settings > Organization and access**, opens `/etc/claude-desktop/managed-settings.json`, and adds the ID as a quoted JSON string at the top level of the existing object, next to the keys already present. The key that holds it is `importThirdPartyHistoryIntoOrgUUID`. Keeping these computers off other organizations and personal accounts is optional and uses `forceLoginOrgUUID` with the same ID.

```json
{
  "importThirdPartyHistoryIntoOrgUUID": "YOUR-ORGANIZATION-UUID",
  "forceLoginOrgUUID": "YOUR-ORGANIZATION-UUID"
}
```